Async tools narrow the scope of the grouping rule for parallel tool calls on the Claude API. That rule says all tool results for one assistant turn go in a single user message. For async tools, an optional feature meant for slow custom tools, it governs only the first `tool_result` block of each call. Any further blocks produced by a call that is still running are delivered in later messages.